A client that drops a stream after 20 seconds of silence could abandon a healthy structured-output response from Claude Opus 5.6 or Claude Sonnet 5.6. Schema-constrained output arrives in bigger chunks, and a long pause can leave a 30-second gap between pings, so the idle timeout has to allow for that. The token budget needs similar generosity. If the JSON should run to roughly 1,000 tokens, allow around 2,000, since unreturned output can be counted against the Claude API's `max_tokens` limit.